Claude Managed Agents does not offer thinking titles, the beta status lines that describe what Claude is doing as it reasons. Titles are switched on through `thinking.display`, and an agent has no `thinking` field in which to place that setting. The Messages API is the only Claude Platform API that supports them. An application built on Managed Agents follows the agent's progress through session events.